After a successful request for an investor-update deck, the founder of a drone-mapping startup searches the project folder on her laptop for a new PowerPoint file and finds nothing.

She is looking on the wrong machine. Her Messages API request to `claude-opus-5-6` used the PowerPoint Agent Skill (`pptx`), a pre-built Skill that creates presentations and requires the code execution tool. The deck was created inside the code execution container and saved there as a file.

What reaches her script is the response, which includes a file reference with a file ID. The ID is the `file_id` of an output item within a `bash_code_execution_tool_result` content block. Passing it to the Files API downloads the deck. In the Python SDK:

```python
file_content = client.files.download(file_id=file_id)
file_content.write_to_file("investor_update.pptx")
```

Once those two lines run, a local copy exists for her to open.